### Workspace trust and the `statusLine` setting

The workspace trust dialog gates the Claude Code status line: the bar stays blank until the dialog is accepted. The `statusLine` setting executes a shell command, so Claude Code applies the same workspace trust rule to it that governs hooks in settings files. Trust can be accepted for the folder itself or for a parent directory whose trust extends to that folder, and either one is enough. A configuration like this is subject to the rule:

```json
{
  "statusLine": {
    "type": "command",
    "command": "~/.claude/statusline.sh"
  }
}
```